### Compatibility mode: handshake and MCP tasks

Compatibility mode is the state of Claude Code's v2 Model Context Protocol (MCP) runtime when Claude Code v2.1.323 or later starts with `MCP_SDK_GENERATION=v1`. It makes every MCP server connect with the handshake from before protocol revision 2026-07-28. The `MCP_PROTOCOL_NEGOTIATION` variable, which normally changes whether Claude Code asks servers about that revision, cannot alter this, whatever its value. Tool calls also don't become MCP tasks in this mode. Because the mode weakens sign-in checks too, remove the variable when your servers work without it.